A contract-review service fans hundreds of agreements out across agents, and its dashboard spinner sometimes keeps turning when no agent seems busy. The developer suspects a hang.

This is normal for dynamic workflows in Claude Managed Agents (beta, header `managed-agents-2026-04-01`). A workflow run is a job the agent starts to process many pieces across its own threads. A run that is running holds the session at `running`, including moments when none of its threads is working. During that time, the one `session.status_idle` that can arrive carries `requires_action`, which means no thread is working and one is waiting on your client.

An idle run has no such hold. Once every open run is idle, the session can report `idle`, either at the budget (`budget_reached`) or following an interrupt. The dashboard should therefore not read `idle` as "all contracts reviewed", because runs may still be open.